**Model Context Protocol: Advanced topics (Claude Academy course)**

"Model Context Protocol: Advanced topics" is a course on Claude Academy that picks up where the basics of the Model Context Protocol (MCP) leave off. Its three headline subjects are sampling, notifications, and roots. Each protocol flow is taught through an interactive walkthrough, so learners step through how MCP clients and servers exchange messages for that feature.